Manual exports and periodic reviews don't scale, according to Anthropic, yet compliance teams must depend on them when audit data cannot be reached programmatically. Anthropic ties the problem to regulated industries like financial services, healthcare and legal, where organizations need a detailed record of who accessed what, when it happened, and what changed. This was the company's stated reason, on March 30, 2026, for offering the Compliance API on the Claude Platform.